**Q: The inputs are typed, so I assume the SDK has validated them before my method runs. And if a click is slightly off-screen, I can snap it to the edge?**

No on both counts. The Anthropic TypeScript SDK does not check the `input` passed to computer toolset tools; it is simply what the model sent. Validation belongs in your subclass of the beta class `BetaAbstractComputerToolset20260801`. Throw `ToolError`, imported from `@anthropic-ai/sdk/helpers/beta/toolsets`, in these cases:

- A field is missing or malformed.
- A coordinate lies outside the display. Reject it and do not clamp it to the edge.
- A `duration`, `repeat` or `scroll_amount` has a value that your backend should not honor.

The model reads the error's text and the run continues.